The WIF reference is the place where the details of Workload Identity Federation (WIF), Claude Platform's authentication with short-lived tokens from your own identity provider, are specified. On the configuration side it covers environment variables and profile configuration. On the enforcement side it lists the validation rules and the errors that belong to WIF. One example of a WIF environment variable is `ANTHROPIC_IDENTITY_TOKEN_FILE`, which is set to the path of a file holding the workload's identity token, such as a SPIFFE JWT-SVID.